**The redirect URI's two callback shapes**

The redirect URI is where `auth.claude.com` sends the browser once a user has answered the approval page in Sign in with Claude (beta). `iss` and `state` appear in the query string whatever the answer was. Approval adds a one-time `code`:

```text
https://app.example.com/claude/callback?code=AUTH_CODE&iss=https%3A%2F%2Fidentity.anthropic.com%2Fusers&state=RANDOM_STATE
```

When the user declines, no code is sent. Its place is taken by `error=access_denied` and an `error_description`, for instance `the user declined the request`.